# Design note: what the Claude apps gateway shows developers when an upstream fails

The Claude apps gateway makes two decisions about an upstream error: which response to return, and how much of its text to reveal.

## Which response

A status that doesn't trigger failover goes back to the developer from the upstream that produced it. If all attempted upstreams fail in ways that do trigger failover, the gateway prefers the last `429`, then the last `401` or `403`, then the last `404`, then the last `501`. With none of those available it answers `502`, `all upstreams failed (N attempted)`. N is the number of `upstreams` entries, skipped ones included, less those whose `groups` list excludes the developer. An upstream's status code is always preserved when its response is the one returned.

## How much text

Error bodies from an Anthropic API upstream arrive unchanged. Other providers can mention account IDs, role ARNs and project IDs in their errors, so the complete text goes to the gateway's operational log, and the developer sees one of the following:

| Response from an upstream other than `provider: anthropic` | Developer sees |
| - | - |
| `400` or `413` in Anthropic's standard error envelope | The upstream's message, such as `prompt is too long` |
| `400` or `413` in the provider's own shape | A `capability_rejected:` token |
| The same, when unclassifiable | `upstream rejected the request` (`400`) or `request too large for this upstream` (`413`) |
| Any other status | Generic copy, such as `upstream rate limit exceeded` on a `429` |

Claude Platform on AWS, Google Cloud's Agent Platform and Microsoft Foundry use the standard envelope for model API rejections. Keeping the message or substituting the token requires gateway v2.1.233 or later.